Need a new IAM role, or a fresh Amazon Bedrock project, for your work with Claude Managed Agents on Amazon Bedrock? Neither one will come from the `provider "anthropic"` block that has `platform = "bedrock"`. Its `workspace_id` argument refers to a project, either `default` or an ID starting with `proj_`, without creating it. Creating IAM roles and creating Amazon Bedrock projects are both jobs that the Anthropic Terraform provider doesn't do.